A senior advisor opens a drafted list of proposed portfolio changes and finds one column unfinished, marked for him to fill in. This is intended behavior in the Rebalance Rationale Memo of Anthropic's Claude for Financial Advisors plugin.

Its Adjustments & Rationale table has six columns: Account, Action, Security, Amount, What it addresses, and Advisor's rationale (why this serves the client's interest). The fifth column is taken from the draft plan's own "What it addresses" entry. The sixth follows a stricter rule. The template tells Claude to enter the rationale "only as the advisor stated it in this conversation" and otherwise to write "— advisor to complete".

The rule matches the plugin's design, in which the advisor exercises judgment and makes the recommendation. He can state his reasoning in the conversation so that it is recorded, or write it into the cell himself.